**How a closed custom tool call gets executed by mistake**

A reviewer spends a minute reading a request and then approves it. The client sends `user.tool_confirmation`, receives HTTP 200, runs the tool and posts `user.custom_tool_result`. Every step looked successful, yet the call may no longer have been open. Claude Managed Agents returns 200 for the confirmation of a closed call too, and a call can be closed while its approval is under way. The cause in this case is an interrupt that landed during the review.